Switching suppliers is not always the right response to a problem a supplier caused; a corrective action with the incumbent can be the better outcome, and a buyer needs that incumbent's price beside the alternates. So a supplier implicated by a supplier-caused flag is kept among the candidates and clearly marked. The candidates otherwise come from the plant's ERP vendor records, as the suppliers already qualified for the commodity, with the current supplier included for comparison. The supplier-quote-request skill of the Claude for Manufacturing plugin builds its list this way.